Following what happens during a Zoom RTMS session, apart from the media itself, relies on event callbacks of the `@zoom/rtms` client listed in the Zoom plugin's SDK Quickstart. Confirmation of a join comes through `onJoinConfirm(reason)`. Participant events use `onParticipantEvent(event, timestamp, participants)`, and a change of active speaker uses `onActiveSpeakerEvent(timestamp, userId, userName)`. When screen sharing starts or stops, `onSharingEvent(event, timestamp, userId, userName)` fires. The session's end is reported by `onLeave(reason)`.

```javascript
client.onSharingEvent((event, timestamp, userId, userName) => {
  console.log(`Sharing ${event}: ${userName}`);
});
```